**First step for Claude on `bedrock-runtime`: the access request**

Bedrock > Model Access, a screen in the AWS Console, is where an AWS account asks for Anthropic models. Submitting that request comes before any call to Claude on Amazon Bedrock's `bedrock-runtime` endpoint, which serves the `InvokeModel` and `Converse` APIs. The set of Anthropic models on offer is not the same in every AWS region, so check AWS's documentation on model availability by region for the latest information on where a given Claude model can be used.